**`/logout`, `/login`, and `claude update` for Claude Code login issues**

Running `/logout` and then `/login` switches accounts in Claude Code, which is one of the three most common fixes for login issues:

```text
/logout
/login
```

The second fix, `claude update`, applies when the enterprise auth option is missing:

```bash
claude update
```

Restarting the terminal after updating is the third. Administrators can pass these steps to developers who have trouble signing in.